**Q: Two skills write to the same claude-for-manufacturing register row. What stops one from wiping out the other's data?**

The quality register record contract's carry-forward rule does. Because `ArtifactData` `set` replaces the whole document, a skill in the claude-for-manufacturing plugin reads the existing row first and carries forward every field it does not own. The contract spells out two cases. First, `root-cause-capa` never blanks the escape clock (`escape_clock`), the notification deadline that `ncr-writeup` copies from the nonconformance report (NCR). Second, `ncr-writeup` re-run on an NCR never blanks the 8D fields, the investigation fields such as `eight_d_step` and `leading_cause` that `root-cause-capa` adds when it drafts the 8D.